Position in the log is decided at append time, and it stays outside the set of fields that form an event's leaf (its entry in the beta Access Transparency transparency log). The Compliance API still reports the position, as an integer, on events from `GET /v1/compliance/activities`. Only two activity types can have it, `anthropic_access` and `cmek_preserve`, and they have it whenever a leaf exists. The key to read is `transparency_log_leaf_index`.